**Contacting Anthropic's team to delete a Claude account**

Contacting Anthropic's team is the required route for deleting a consumer Claude account (Claude Free, Pro or Max) in some scenarios. The usual route is to open Settings, select "Account," and click "Delete Account." When a particular account falls under one of the scenarios that need the team's involvement, a note in the account says so, which means the user can check the account itself to learn which route applies.